# Three rhythms of competitive research: a schedule from the competitive-brief skill

The competitive-brief skill in the Marketing plugin of Anthropic's knowledge-work-plugins repository recommends a research cadence with three intervals, plus uses that arise from events.

**Ongoing: real-time alerts.** The skill advises setting up alerts for a competitor's brand mentions, press and job postings. Job postings matter because the skill regards them as hiring signals: they indicate a company's strategic direction, for instance when it recruits for a new market or a new product line.

**Monthly: competitive monitoring.** Once a month, the recommendation is to scan for new announcements, new content and changes in messaging.

**Quarterly: deep competitive analysis.** Each quarter calls for full research across all sources. That includes the third-party material the skill classes as secondary sources. Review sites (G2, Capterra, TrustRadius and Product Hunt) reveal themes in customer sentiment. Analyst reports from Gartner, Forrester and IDC show market positioning and category placement. News coverage in TechCrunch and industry publications supplies information on funding, partnerships and narrative.

**As needed: a specific occasion.** Apart from the calendar, the skill's description gives three situations for using it:

- A competitor makes a move and its impact needs to be assessed.
- Sales battlecards are being built.
- A marketer is searching for positioning gaps and for messaging angles that competitors haven't claimed.

An alert about a rival's product launch, for example, matches the first situation, and the user could run `/competitive-brief` with that rival's name.